On delivery, the Claude API appends `/v1/traces` to a telemetry destination's base URL. For that reason the base URL you register with `POST /v1/organizations/telemetry_destinations` should stop before that per-signal path, although a prefix like `/otlp` is fine. Some OpenTelemetry collectors listen for traces elsewhere. In that case you keep the base URL in `endpoint_url` and also give the traces address in `traces.endpoint_url`.

```json
{
  "endpoint_url": "https://gateway.example.com",
  "workspaces": { "type": "all" },
  "traces": { "endpoint_url": "https://gateway.example.com/ingest/spans" }
}
```